**Questions new Claude Science users ask about compute**

*Do I need to set anything up before Claude runs an analysis?*
No. Claude Science runs code in Anthropic's cloud by default, with nothing to configure. That option works best for quick analyses and small datasets.

*When should I move off the cloud?*
Use your own computer when you want data to stay loaded longer. For large or long-running jobs, connect a server, lab machine or cluster.

*Where is the setting for my own computer?*
It's in the Claude desktop app. Open **Science** from the sidebar, or **Settings > Capabilities** if the sidebar doesn't list it, and switch on **Let Claude Science run code on this computer** in the **Your computer** area.

*Can code use software installed on my Mac?*
By default, code on a Mac runs in a virtual machine that is separate from your other software. On Apple silicon, **Run directly on this Mac** moves it into a sandbox where installed software is usable. Two trade-offs apply: your files have less protection than in the virtual machine, and code can read the folders you add without being able to change them. The setting needs app version 19.9903 or later, or on Team and Enterprise plans 19.28495 or later with an Owner allowing it.

*How do I tell Anthropic that I need more compute?*
Email claude-science-feedback@anthropic.com. Anthropic has Claude summarize these messages, shares the feedback within the company, and may use it to improve its products and safety models. Keep passwords, keys, patient data and unpublished results out of the email.